**Response fields of List Telemetry Destination Workspaces**

A response from List Telemetry Destination Workspaces, the Claude API's `GET /v1/organizations/telemetry_destinations/{destination_id}/workspaces`, has two top-level fields. `data` is an array of `TelemetryDestinationWorkspace` entries for the current page, newest first. `next_page` is either a string cursor for the next page or null on the last page.

```json
{
  "data": [
    {
      "created_at": "2019-12-27T18:11:19.117Z",
      "telemetry_destination_id": "telemetry_destination_id",
      "type": "telemetry_destination_workspace",
      "workspace_id": "workspace_id"
    }
  ],
  "next_page": "next_page"
}
```